**Claude told my user about odd text in a tool's output, then just waited**

*Using `claude-opus-5-6` with async tools. Every request succeeded. My logs show that I sent a finished job's result along with a `pause_turn` response. Related?*

It may well be. The Messages API accepts a late result (the later `tool_result` for a call you marked `"running"`) together with a paused response, so no error points to the mistake. Claude, however, might take that result for text inside the output of the server tool or MCP connector call, mention it to the user, and wait.

Fix the ordering in your loop. Return the `pause_turn` response with no `user` message after it, and send the late result after the next response that isn't paused.